# Onboarding memo: what our Go service reads in each cloud

Welcome to the team. Our service calls Claude with the Anthropic Go SDK and ships to three environments. Each one has a dedicated constructor, and we supply settings through environment variables. The imports look like this:

```go
import (
	anthropicaws "github.com/anthropics/anthropic-sdk-go/v2/aws"
	"github.com/anthropics/anthropic-sdk-go/v2/foundry"
	"github.com/anthropics/anthropic-sdk-go/v2/googlecloud"
)
```

Please keep the `anthropicaws` alias on the first line. Our AWS code also imports `github.com/aws/aws-sdk-go-v2/aws`, and the alias prevents a name collision between the two packages.

**Microsoft Foundry.** The client comes from `foundry.NewClient(cfg)`, where `cfg` is a `foundry.ClientConfig`. This constructor has no context argument. It needs a credential and a resource, which we provide as `ANTHROPIC_FOUNDRY_API_KEY` and `ANTHROPIC_FOUNDRY_RESOURCE`. The equivalent config fields are `APIKey` and `Resource`. To authenticate with Microsoft Entra ID, set `AzureADTokenProvider` on the config in place of `APIKey`.

**Claude Platform on AWS (beta).** We call `anthropicaws.NewClient(ctx, cfg)` with an `anthropicaws.ClientConfig`. The deployment sets `ANTHROPIC_AWS_WORKSPACE_ID`. On a laptop, filling in `WorkspaceID` on the config is the alternative.

**Claude Models on Google Cloud, Anthropic managed (beta client).** Here the call is `googlecloud.NewClient(ctx, cfg)` with a `googlecloud.ClientConfig`. The workspace ID comes from `ANTHROPIC_GOOGLE_CLOUD_WORKSPACE_ID` or from the config's `WorkspaceID` field. Do not reach for the `vertex` package in this environment, because it serves the Google-managed offering.

```bash
export ANTHROPIC_FOUNDRY_API_KEY="..."
export ANTHROPIC_FOUNDRY_RESOURCE="..."
export ANTHROPIC_AWS_WORKSPACE_ID="..."
export ANTHROPIC_GOOGLE_CLOUD_WORKSPACE_ID="..."
```